An `agents.create()` request in Claude Managed Agents can carry nine configuration fields, and seven of them may be omitted: `system`, `tools`, `mcp_servers`, `skills`, `description`, `multiagent` and `metadata`. The remaining two, `name` (a human-readable name) and `model` (the Claude model to use), are mandatory. A TypeScript SDK call that supplies only the required fields looks like this:

```ts
const agent = await client.beta.agents.create({
  name: "Release Notes Writer",
  model: "claude-opus-5-6",
});
```